**If my message to Claude points at an uploaded file whose expiry has passed, does the API just skip the file and carry on?**

No. A Claude message request that references an expired Files API file fails. Plan for that in any application that stores file IDs and reuses them later.

In the Anthropic Go SDK (1.65.0 or later, using `client.Files` with no beta header), the expiry is set at upload with `ExpiresInSeconds` and can't be changed afterward. The returned metadata carries `ID`, the `file_id` that messages reference, and `ExpiresAt`, the expiry time. Saving the two together lets your code check whether a file is still within its lifetime before building a message around it.